**`allowManagedMcpServersOnly` across admin sources**

`allowManagedMcpServersOnly` is the MCP server lock in Claude Code managed settings. Starting with Claude Code v2.1.273, it applies even when set in an admin source ranked below the winning one, the source Claude Code selects for managed settings. While the lock is on, Claude Code takes the managed `allowedMcpServers` list from the highest-priority admin source that defines such a list.

```json
{
  "allowManagedMcpServersOnly": true,
  "allowedMcpServers": [{ "serverUrl": "https://mcp.internal.example.com/*" }]
}
```